Mei runs several browsing agents at a travel startup, and each may visit a different list of sites. She has been pasting the same check into every script with the hostnames edited by hand. With the browser toolset (`browser_toolset_20260801`) in the Anthropic Python SDK, one factory can take the host list and return a `BetaURLPolicy`, the function that checks each `navigate` address:

```py
import re
from urllib.parse import urlsplit
from anthropic.tools import ToolError
from anthropic.tools.browser import BetaURLContext, BetaURLPolicy

def example_policy(allowed_hosts: list[str]) -> BetaURLPolicy:
    hosts = [host for host in (entry.strip().lower().rstrip(".") for entry in allowed_hosts) if host]

    def policy(_context: BetaURLContext, url: str) -> None:
        if re.search(r"[\s\x00-\x1f\x7f]", url):
            raise ToolError("blocked: the address contains whitespace or a control character")
        with_scheme = url if re.match(r"[a-z][a-z0-9+.-]*:", url, re.I) else f"https://{url}"
        parts = urlsplit(with_scheme.replace("\\", "/"))
        host = (parts.hostname or "").lower()
        if parts.scheme not in ("http", "https") or not any(host == h or host.endswith("." + h) for h in hosts):
            raise ToolError(f"blocked: {url} is not on an allowed host")

    return policy
```

It admits only `http` or `https` addresses whose host equals an allowed host or ends with a dot plus that host, which covers subdomains. Mei passes `url_policy=example_policy(["example.com", "iana.org"])` to her browser driver. This is an example, not a production policy.